An exam-question generator has twelve worker services that call Claude on behalf of training companies. The team now wants each call labeled with the company it serves, and someone estimates a week to reissue credentials for all twelve.

The label is a user profile ID, the opaque `uprof_` value that lets Anthropic attribute a request to one end customer. Sending it works with any credential that can call the Messages API, provided the credential comes from the organization that serves the end customers, which is where the user profiles are created. Workers whose credentials already belong to that organization can keep them.

Stricter requirements apply only to creating and managing user profiles, which takes an access token with the `workspace:developer` scope and the developer role or higher. On a cloud platform, the platform determines how IDs are sent.